**Q: We're standardizing our AI tooling on Microsoft Foundry, and I thought Claude was only on AWS and Google Cloud. Does my custom agent loop need another home?**

It can stay on Microsoft Foundry, which is a supported platform for the Claude Messages API. That API gives direct model prompting access and is the option best suited to custom agent loops and fine-grained control. Its status on Microsoft Foundry is "Available", and that status applies to all models.

Microsoft Foundry is one of seven platforms with this status. The other six are the Claude API, Amazon Bedrock, Amazon Bedrock (bedrock-runtime), Claude Platform on AWS, and Claude Models on Google Cloud in its Anthropic managed and Google managed forms.